A lab-automation engineer, Ravi, records the time when each tool starts, so his agents never see the forty seconds that a slow instrument query costs them. The Claude Cookbook recipe "Multi-agent teams under latency pressure and budgets" stamps at send time instead. In its Python agent loop, `stamp_elapsed` runs right before every Messages API call and appends a line such as `[elapsed 192s]` to the newest user message:

```python
if show_clock:
    line = stamp_elapsed(messages, clock)  # <- addition 1: the clock, before every call
```

Here `clock` is the team's shared stopwatch. On the first turn the line follows the task prompt, so the agent is shown the elapsed time before doing anything. Afterwards it goes at the end of the last tool result, next to any messages from other agents. Time spent waiting on helpers or on a slow tool therefore shows up in the number.